**Designing a long-running agent's tool handling**

A long-lived agent on Claude Fable 5.1 should keep its earlier reasoning usable from the first turn to the last. For tools, that means the wording sent at the start of the conversation is never revised, and changes in availability are made by reference instead of by inserting or deleting plain tools. A harness built this way on the Claude API avoids the two preserved-thinking prefix breaks known as `tool_schema_changed` and `tool_set_changed`.